**Architecture decision record: adding an advisor to the schema-migration agent**

**Context.** The agent that rewrites our database migration scripts runs on `claude-sonnet-5` through Claude Platform on AWS. Its tasks are complex and span many turns, and we want stronger plans without moving every token to a bigger model.

**Option under review.** Claude's advisor tool lets the working model (the executor) consult a higher-intelligence model (the advisor) mid-generation. It offers quality close to that of the advisor alone, with most tokens still generated at executor-model rates.

**Availability.** The tool is offered on the Claude API, on Claude Platform on AWS, and on Claude Models on Google Cloud (Anthropic managed). Its status is beta on each of the three, and requests carry the header `advisor-tool-2026-03-01`.

**Candidates.**

- *Opus advisor.* With a Sonnet executor on complex tasks, total cost stays similar or drops.
- *Claude Fable 5.2 advisor.* With a Sonnet executor on complex tasks, this choice maximizes the quality lift.
- *Haiku executor with an Opus or Fable advisor.* This setup is meant for teams already on Haiku that want more intelligence. It costs more than Haiku alone and less than switching the executor to a larger model. We are not on Haiku, so it is recorded only for completeness.

**Decision.** Trial `claude-opus-5-6` as the advisor first, then compare it with Claude Fable 5.2.

**Consequences.** Results depend on the task, so adoption waits for an evaluation on our own migrations. If we later upgrade the executor, we repeat the evaluation, since the gain shrinks as executor capability nears the advisor's.